A Claude project's settings include a way to turn off messaging for that project. Messaging between projects is the beta feature, announced by Anthropic on December 22, 2026, through which one project can message a user's other projects in the Claude apps. The user turns it off for a given project from within that project's own settings.